The skyline-development skill is one of Brendan MacLean's most-used Claude Code skills for Skyline, the MacCoss Lab's open source protein analysis software. It orients Claude to the project and to its documentation. A companion, the version-control skill, encodes the project-specific conventions for commits and pull requests (PRs). Both use skills, an open format for giving agents capabilities and expertise.